The AWS Core plugin, found in the Claude plugin marketplace, includes skills for authoring infrastructure-as-code, the practice of defining cloud resources in code. Its listing names two tools for this work: CDK and CloudFormation. These skills form one part of a plugin whose overall purpose is building, deploying, and operating applications on AWS, alongside skills for core services and databases.